**Finding the stage and destination of an older MCP extension**

To learn the stage of a Model Context Protocol (MCP) extension, check the extensions page, which lists each extension alongside its stage. For a Beta extension that predates the lifecycle rules, that page also carries the intended destination, Core or Stable, recorded by its Extension Maintainers because the original SEP names none. No fresh proposal was required: the original SEP, such as SEP-2127 for `ext-server-card`, stands as the SEP for the stage. These extensions retain their identifiers and their behavior on the wire. SEP-3392, created 2026-09-25, set this transition.